After a reorder of guitar strings, a music store owner searches his ledger for the purchase order and wonders why the accounts-payable step didn't create one there. According to the `restock` skill in Anthropic's Small Business plugin, that isn't the job of `ap-processor`, the skill that stages what a reorder will cost. `ap-processor` does not create purchase orders in the ledger. It reads them when a bill arrives, to run the three-way match, which compares the bill against the purchase order (PO) against the receiving ticket. The PO itself stays with `inventory-planner`, which saves it and hands it to him. What `ap-processor` needs from the restock is a coded record, sitting where that later match will look for it.